**Q: History replay works. What should the second loop, over the live Claude Managed Agents stream, look like in TypeScript?**

It does three things: ignores items without an ID, handles unseen events, and checks for the end of the turn.

```ts
for await (const event of stream) {
  if (!('id' in event)) continue
  if (!seenEventIds.has(event.id)) {
    seenEventIds.add(event.id)
    handle(event)
  }
  if (event.type === 'session.status_terminated') break
  if (event.type === 'session.status_idle' && event.stop_reason.type !== 'requires_action') break
}
```

`seenEventIds` is the set you filled while reading `events.list()`, and `handle` is your handler. The `'id' in event` test is there because live previews have no ID to dedupe on. The two `break` checks sit outside the seen-ID block so that they also run on events already found in the history.